A problem may open with "n=3", "N=pq", "AB=AC" or "f(x)=…" without being mistaken for a configuration option. A single-letter or not-all-capitals left side marks mathematics, and so does a right side that is not a whole number, which is why "AB=AC" qualifies despite its capitals. Equals signs deeper in the statement are also left alone. MAX_ROUNDS=8, by contrast, is taken as a setting. The skill that draws this line is `/math-proof:siege` in Claude Code's math-proof plugin.